Fatima manages software tools for a university research lab. She can read the lab's simulation code on GitHub but has no permission to push to it. When she tries to add that repository during PR Steward setup, the **Claude Ship** page (https://claude.ai/admin-settings/claude-ship) says that her GitHub account "cannot push to that repository". The same problem can appear as a message that adding the repository "needs write access".

PR Steward is the Claude feature that watches GitHub pull requests, and both messages point at the access of the connected GitHub account. Fatima has two ways forward. She can connect a GitHub account that can push to the repository. Alternatively, she can ask an Owner or a Claude Ship admin of her Claude organization to add it, provided that this person can push to the repository.